**`has_more`, `next_page`, and `page` in the Claude for Government Analytics API**

`has_more` and `next_page` control pagination in the Claude for Government Analytics API (beta). `has_more` says whether more rows remain, and `next_page` is the value that reads them. While `has_more` is `true`, send the same request again with `page` set to `next_page`. Keep the other parameters as they were; `limit` is the one you can change. Omitting `page` returns the first page again. On a 400 `cursor_param_mismatch` error, start over from the first page without `page`. For this query's next 1,000 members, add `&page=` and the value of `next_page`:

```text
?group_by[]=actor&limit=1000&starting_at=2026-10-01T00:00:00Z&ending_at=2026-11-01T00:00:00Z
```